**What ends up in state when I manage my Anthropic organization with Terraform?**

*I'm about to put our organization setup under the Anthropic Terraform provider and want an inventory of what the state will contain before I pick who can read it.*

For organization resources, the Anthropic Terraform provider (in beta) leaves four kinds of information in state, Terraform's plain-text record of what it manages:

* How your workspaces and service accounts are laid out
* Your federation issuers and federation rules
* The identifiers of your encryption keys
* The endpoint URLs and header names of your OpenTelemetry destinations

A fifth kind is conditional: members' names, emails, and roles are added if your configuration uses the `anthropic_organization_user` or `anthropic_organization_users` data source.